Passing no beta names does not always stop an Anthropic SDK from sending `files-api-2025-04-14`. Earlier releases add that Files API header to calls made through the beta namespace, so staying there removes it only on releases that have stopped sending it. Switching namespaces removes the header. In Python, TypeScript, and Ruby, move from `client.beta.files` to `client.files`. C# and Go replace `client.Beta.Files` with `client.Files`, Java and Rust replace `client.beta().files()` with `client.files()`, and PHP replaces `$client->beta->files` with `$client->files`.